A new hire at a meditation-app company drafts a migration plan: wipe the keyless-access setup that a colleague built by clicking through the Claude Console, then rebuild it from code. There is a better first step.

Issuers, service accounts and rules made with the Console's **Connect workload** wizard are Workload Identity Federation (WIF) resources that the Claude Admin API can list. They should be listed and imported into infrastructure-as-code state instead of being recreated. With the Python SDK and an `org:admin` OAuth token:

```python
import anthropic

client = anthropic.Anthropic()

for sa in client.organization.service_accounts.list(limit=20):
    print(f"{sa.id}: {sa.name}")

for issuer in client.organization.federation.issuers.list(limit=20):
    print(f"{issuer.id}: {issuer.name}")
```

The output shows service accounts (`svac_...`, the non-human identities) and federation issuers (`fdis_...`, the registered identity providers). Federation rules (`fdrl_...`) come from `client.organization.federation.rules.list`. Those IDs identify the resources to import.